Customers of a photo-archive captioning service choose their Claude model from a dropdown. The developer wants to show "explain my prompt cache misses" only where it works. The matching feature is cache diagnostics, which compares consecutive requests and reports where they diverged. It is stable on the Claude API and on Claude Models on Google Cloud (Anthropic managed). The supported models are:

- Haiku: `claude-haiku-4-5-20251001`, `claude-haiku-5-5`
- Sonnet: `claude-sonnet-4-6`, `claude-sonnet-5`, `claude-sonnet-5-5`, `claude-sonnet-5-6`
- Opus: `claude-opus-4-5-20251101`, `claude-opus-4-6`, `claude-opus-4-7`, `claude-opus-4-8`, `claude-opus-5`, `claude-opus-5-5`, `claude-opus-5-6`
- Mythos: `claude-mythos-preview`, `claude-mythos-5`, `claude-mythos-5-1`, `claude-mythos-5-2`
- Fable: `claude-fable-5`, `claude-fable-5-1`, `claude-fable-5-2`

The service can hold these twenty identifiers in an allow-list and enable the option when the chosen model matches. For those models, each request carries a `diagnostics` object whose `previous_message_id` is `null` on the first turn and the previous response's `id` afterwards.